`get_earnings_from_identifiers` supplies the earnings history in the S&P Global plugin's `earnings-preview-single` skill (anthropics/financial-services repository). Claude calls it to collect past earnings dates that fall within the 12-month price window, which are used to annotate the report's stock chart. The dates are written immediately to `/tmp/earnings-preview/earnings-dates.csv`:

```
ticker,earnings_date,call_name,source
D,2025-05-02,Q1 2025 Earnings Call,get_earnings_from_identifiers(identifier='D')
```